Reading a request URL from right to left is a quick way to tell the two Claude offerings on Google Cloud apart. A final segment with one of these suffixes identifies Claude Models on Google Cloud (Google managed):

```text
:rawPredict
:streamRawPredict
```

A tail that looks like a Claude API path, for instance `.../invoke/v1/messages`, identifies Claude Models on Google Cloud (Anthropic managed). Such a URL also contains your workspace ID and goes to the host `claude.googleapis.com`.